Sophie Cornay, Business Unit Manager of Qonto's AI Lab, said that Qonto, as a financial institution, needs to work with providers that are compliant. In Anthropic's case study on Qonto she set out the order of priorities: "Security is the foundational layer, and then it's about performance." Qonto accessed Claude for its AI agents through Amazon Bedrock, with GDPR and EU AI Act compliance handled at the provider level.